**Relayed messages and pasted logs under async tools**

Relayed messages and pasted logs are outside text that reaches Claude through a `user` message. During a running async tool call on the Claude API, Claude sometimes treats this text as the call's result, even though the application sends results only in `tool_result` blocks. An application that relays such text should have its code say where the text came from and should never send it as a `user` message on its own. Holding back a risky step can't depend on how Claude reads the text.